A systems administrator at a university already has a script that signs in to Zoom's REST API. He is trying Zoom's beta query interface and asks whether it needs a different login method and how long his credentials last.

The GraphQL reference in the partner-built Zoom plugin, found in Anthropic's knowledge-work-plugins repository, says the Zoom GraphQL API (Beta) uses the same OAuth 2.0 authentication as the REST API. Server-to-Server OAuth is supported, and so is user-authorized OAuth. Each request carries the access token as a bearer token and declares a JSON content type:

```javascript
const headers = {
  'Authorization': `Bearer ${accessToken}`,
  'Content-Type': 'application/json'
};
```

Access tokens are valid for 1 hour, so a script of his that runs longer than that needs a new token partway through.